The `audit-support` skill in Anthropic's finance plugin explains that SOX Section 404 requires management to assess the effectiveness of internal controls over financial reporting (ICFR). It lays out six steps:

1. Scoping: identify significant accounts and relevant assertions.
2. Risk assessment: evaluate the risk of material misstatement for each significant account.
3. Control identification: document the controls that address each risk.
4. Testing: test the design and operating effectiveness of key controls.
5. Evaluation: assess whether deficiencies exist and how severe they are.
6. Reporting: document the assessment and any material weaknesses.